**Who may read which stored secret**

A runner reading the secret it starts with is allowed, and so is the proxy reading secrets that belong to it. Beyond those two cases, any identity reachable from a Claude Code self-hosted session has to be denied read access in the secret manager to what the orchestrator, the runners, and the proxy rely on. Administrators apply this rule while securing the self-hosted Agent Proxy, which is in public beta.